**Keeping one path style in a HubSpot workflow**

A single HubSpot CRM workflow should not combine `v3`/`v4` paths, such as `/crm/v3/objects/{type}`, with date-based paths. That rule opens the endpoint reference that Anthropic ships in its claude-tag-plugins repository on GitHub. Anyone looking for how to prepare a request, meaning the bearer header and the `hsapi()` helper, is sent to `SKILL.md` instead, and the endpoint listing itself lives in `references/api.md`. Both files are part of the hubspot-api skill in the hubspot plugin.